`/.well-known/openid-configuration` is one of two things the SPIRE OIDC Discovery Provider publishes; the other is a JSON Web Key Set (JWKS) endpoint for the trust domain's JWT signing keys. The provider is a standalone helper. While it runs, SPIRE's JWT-SVIDs, which are workload identities issued as signed JSON Web Tokens, validate like any other OIDC token. Anthropic's Workload Identity Federation relies on this in `discovery` mode for the Claude API.